`/kb-article`, the knowledge base drafting skill in Anthropic's customer-support plugin, is run as a slash command followed by one argument. That argument can be a resolved issue, a reference to a ticket, or a description of a topic. The usage pattern and a sample call for a frequently asked question look like this:

```
/kb-article <resolved issue, ticket reference, or topic description>
/kb-article Common question: how to set up webhook notifications
```